**Briefing: security review before an AI-built MVP ships**

*Background.* In Anthropic's guide "The Founder's Playbook: Building an AI-Native Startup," Claude Code is the main tool for generating, testing, debugging and iterating on a minimum viable product (MVP), once architecture and scope have been defined. Sessions are meant to carry out earlier product decisions without introducing fresh ones, and the founder should finish with code whose structure they can explain. The guide also holds founders responsible for knowing what is in the codebase and for not shipping obvious vulnerabilities to real users.

*What Claude contributes.* According to the Playbook, Claude can perform a useful first-pass security review of AI-generated code and will catch a meaningful fraction of common vulnerabilities.

*The limit.* That review does not replace security tooling or, at higher stakes, a human reviewer. Founders who treat it as a substitute, the guide warns, "are the ones who end up in the breach stories."

*The review brief.* Ahead of any deployment to real users, the founder asks Claude to check core application code in four areas:

- authentication and session handling
- data exposure in API responses
- input validation and injection risks
- dependencies with known vulnerabilities

*Claude Code Security.* This product scans codebases for security vulnerabilities and suggests targeted patches for human review. The Playbook says it surfaces issues that traditional methods often miss. It was a limited beta release when the guide was published, so founders are told to check current availability before building it into a workflow.

*The standard for findings.* Every item that Claude surfaces is "a required fix, not a suggestion." Where Claude Code Security is available, the founder runs a full scan and holds everything it flags to that same standard.